**Our marketplace is a public GitHub repo and `/plugin marketplace add` handles it fine, so org sync on claude.ai should too, right?**

Not in that setup. Organization sync, the Team and Enterprise option in the **Marketplaces** tab or page of **Organization settings** on claude.ai, applies stricter rules than Claude Code's `/plugin marketplace add` command. For repositories on github.com and gitlab.com, the marketplace repository must be private or internal, so a public one doesn't qualify. Sync also accepts only a subset of the plugin source types, which means an entry that installs through the add command may use a source that sync won't take. Working with the command proves nothing about sync, so check the repository's visibility and each entry's source type first.